Owen, an onboarding specialist, sent setup steps to a school administrator and heard nothing back. He wants to nudge without sounding impatient.

The customer-support plugin in Anthropic's knowledge-work-plugins repository gives its `/draft-response` skill a short template for following up after silence:

```
Hi [Name],

I wanted to check in — I sent over [what you sent] on [date] and
wanted to make sure it didn't get lost in the shuffle.

[Brief reminder of what you need from them or what you're offering]

If now isn't a good time, no worries — just let me know when would be
better, and I'm happy to reconnect then.

Best,
[Your name]
```

Owen fills in what he sent and the date he sent it. He briefly restates what he needs or is offering, and the last lines invite the administrator to name a better time if now isn't good.